**A custom tool named `wait` is not the wait tool**

The wait tool for async tools in the Claude API lets Claude wait for the result of a slow custom tool call. It is declared with this entry:

```json
{ "type": "wait_20261101", "name": "wait", "max_wait_seconds": 600 }
```

A custom tool that you have named `wait` doesn't count as this tool. The `tools` list also can't hold both of them. If your application defines such a custom tool, give it another name. Async tools work on models that support them.